**Q: I run a small nail studio. Is there anything for Claude that helps with day-to-day salon scheduling?**

Yes. Beauty Salon CRM by MakeBox is a plugin in the Claude marketplace made for hair, nail, lash and barber salons that run their CRM, the system holding their client and appointment records, from the chat. With it, a salon can look at the day broken down by stylist, find open time slots, and book or move visits. It also covers client follow-up: reaching out after missed visits, writing to clients who are due for another appointment, asking for honest reviews and planning posts. The plugin needs a CRM connected through MakeBox, since it does not act as a CRM by itself.